# Review checklist: what to inspect before sharing Claude Science work

Each way of sharing in Claude Science can carry along more than the item you had in mind. Check the following before selecting **Share**.

**A chat, shared with teammates in your Team or Enterprise organization**
- Are you comfortable with them having the files you attached? A teammate who continues the chat keeps a copy of its messages and files.
- Were any keys or passwords typed in? The **Details** of a result can show teammates the code that Claude ran in the chat, with such secrets included, plus the names of the result's data files.

**A notebook file, shared by link**
- The code travels with the notebook, so search it for keys and passwords first.
- Confirm that you have the right version open. The link displays a copy of the version you shared.

**A project added from the Claude Science desktop app**
- On Team and Enterprise plans it can be shared like other projects, and teammates can see its files. Expect to find your chats' titles, code, and outputs there, as well as any chats or project memories that were brought over as files.

**A pipeline packaged as a `.skill` file (Team or Enterprise plan)**
- When asking Claude to package the pipeline, request the scripts, package versions, and quality control thresholds, and tell it to leave out data and keys.
- After selecting **Save skill**, test the skill in a new chat on a familiar dataset before sharing it from claude.ai/customize/skills/yours.